`"budget": null` removes the per-run spending cap from a Claude Managed Agents (beta) scheduled deployment. The SDKs and the CLI spell it in their own ways: `budget=None` in Python, `budget: null` in TypeScript, `budget: nil` in Ruby, `.budget(Optional.empty())` in Java, `Budget = null` in C#, and `--budget null` on the CLI. Removal is reversible for a deployment: you can set a budget on it again later, unlike with a session.

```python
client.beta.deployments.update(deployment.id, budget=None)
```